Tomás built a research helper that runs on his laptop, and now his market-analysis colleagues want access. He would like to start small and grow without rewriting it at each step.

Recipe 07 of the Claude Agent SDK cookbook, "Hosting Your Agent" in anthropics/claude-cookbooks, deploys the research agent from recipe 00 through three tiers of operational maturity. Docker handles local and single-VM hosting for the dev loop and internal tools. Modal provides managed serverless hosting with a URL and scale-to-zero. Kubernetes covers multi-tenant deployment in your own cluster.

No rewrite is needed between tiers, because the agent code, container image and HTTP interface are identical across all three. Tomás's case is an internal tool, which the recipe places in the Docker tier. The notebook is `07_Hosting_the_agent.ipynb`, and the companion code is in `hosting/`.